`allowMcpServers` (Java), `allowMCPServers` (PHP), `AllowMcpServers` (C#), `AllowMCPServers` (Go), and `allow_mcp_servers` elsewhere refer to a `limited` networking setting in Claude Managed Agents (beta) that is off by default and should stay off. To let an agent use an MCP server, list the server's host in `allowed_hosts`, and do so only for servers you operate or trust. Managed Agents connects to MCP servers from Anthropic's servers, yet every host you list is also open to sandbox code.